Diego, a freelance integrator, wrote a script for a client that checks where a Claude Tag Bundle is attached in Slack. When a request fails, the script logs the status number and discards the body, which leaves him guessing at the cause.

The detail he wants is in the body. For the Claude API's beta List Bundle Targets endpoint, `GET /v1/organizations/claude_tag/bundles/{bundle_id}/targets`, the specific error code is the value of `error.details.error_code` in the response body. Codes such as `api_key_scope_missing` and `organization_level_scoped_api_key_required`, both sent with HTTP status 403, appear at that path. Diego should parse the body and log that value next to the status. Like any method, this endpoint can also return the Claude API's general HTTP errors, so his script should handle failures beyond the endpoint's specific codes too.